Rule R4, "Below-level scaffolds", in the English language arts reference of Anthropic's `k12-lesson-differentiation` skill states that scaffolds support thinking without revealing answers. It directs Claude to use four kinds of support for students in the below-level tier: sentence supports, graphic organizers, annotation cues and vocabulary supports. Two things are prohibited outright, in the rule's words: "NEVER answer-revealing hints. NEVER simplified content substitutes."